`expected_content_sha256` can be left out of a request to the Claude API's beta Delete a Memory endpoint. Without that query parameter, the deletion is unconditional: the API does not compare the memory's current `content_sha256` with any expected value before deleting. The parameter is needed only when the deletion should depend on the memory's content hash matching a value the caller supplies.